"Created by Priya, v2, see ticket." That is the whole description of a helper in a museum audio-guide builder, written like a note to coworkers. Nothing in it tells the lead agent that this helper trims scripts to fit a time limit.

In a Claude Managed Agents (beta) multiagent session, the reader of a roster agent's `name` and `description` is the coordinator, which chooses whom to spawn from those two fields. They should say what the agent is good at and what to hand it. A Python SDK rewrite:

```python
trimmer = client.beta.agents.create(
    name="Script trimmer",
    description="Shortens narration scripts. Give it the script path and the target word count; it writes a trimmed copy and reports the path.",
    model="claude-sonnet-5-6",
    system="Trim the script you are given without changing facts.",
)
```

Names must be unique across the roster, so a second trimming agent needs a different one. No agent should be named `self`.